**With the nftables egress rule loaded, are services listening on localhost off limits to my Claude Code self-hosted runner?**

Mostly they aren't. The example rule for a runner on a Linux VM behind the self-hosted Agent Proxy (public beta) blocks a resolver on port 53 and rejects SSH on loopback port 22, but it allows other local listeners. These lines in the `runner` chain set that behavior:

```text
meta l4proto { tcp, udp } th dport 53 reject
oif "lo" tcp dport 22 reject
oif "lo" accept
```

Since the last line accepts remaining loopback traffic, you have to handle those services yourself. Stop any local listener on the runner's VM that forwards traffic.